**`WorktreeCreate` and `WorktreeRemove` exit codes**

`WorktreeCreate` and `WorktreeRemove` hooks in Claude Code react to every non-zero exit code, not just the exit code 2 that other events use for blocking. If a `WorktreeCreate` hook exits non-zero, worktree creation fails. If a `WorktreeRemove` hook exits non-zero, removal fails only when the directory still exists afterward.